Autocomplete offers nothing when a Go developer, automating greenhouse irrigation, tries to make her agent send a signed identity token to an MCP server. Her self-hosted Claude Managed Agents server supports this through the `auth` and `agent_token_header` fields, but the Claude SDK doesn't include them.

She has two routes: add the field to the MCP server entry as an extra field, or send the request as plain JSON. The Python, TypeScript, Go, Java, PHP and Ruby SDK pages show how to send extra fields. Some of them show it only for a request's top level, not inside a list entry. In that case she makes `mcp_servers` the extra field and passes the entire list, with the field in its entry:

```json
{
  "mcp_servers": [
    {
      "type": "url",
      "name": "tickets",
      "url": "https://mcp-gateway.example.com/tickets",
      "auth": {
        "type": "agent_token",
        "audience": "https://mcp-gateway.example.com"
      }
    }
  ]
}
```